# Specification: a linter for Managed Agents web tool entries

This internal tool inspects `web_search` and `web_fetch` entries of the agent toolset in Claude Managed Agents (beta, header `managed-agents-2026-04-01`). Its main input is configuration copied from the Messages API server tools, where `allowed_domains` and `blocked_domains` have the same names.

| Rule | Flag when | Reason |
| --- | --- | --- |
| L1 | An entry has `max_uses`, `citations`, or `cache_control` | The toolset does not offer these fields; remove them. |
| L2 | A list has more than 64 domains | Managed Agents caps each list at 64. |
| L3 | A `web_fetch` domain has a path, such as `example.com/*` | Paths are not accepted for `web_fetch`; write `example.com`. |
| L4 | A domain has non-ASCII characters | Managed Agents requires ASCII, so use the `xn--` form. The Messages API accepts Unicode entries, although it recommends against them. |
| L5 | A listed agent allows a host that the session agent's `allowed_domains` does not cover | The entry grants no access. |

Rule L5 concerns multiagent sessions. A listed agent is one in the `predefined_agents` list of `subagents`, and its own `allowed_domains` can only narrow access: it reaches the hosts covered both by its list and by the list of the agent that the session runs.

**Known limit.** A clean lint result, and even acceptance by the API, does not settle the matter. The session checks the configuration again on first initializing the tool. A setting that has since become invalid triggers a `session.error` event, after which the session goes to `idle` with no retry. Work resumes once the session's tools are updated with a valid setting and a new `user.message` is sent.